**Q: Azure Skills plugin: can it deploy from Claude Code, or is it monitoring only?**

It can deploy, going by its listing in the Claude plugin marketplace, and monitoring is only one of the uses named there. Azure Skills is a Microsoft Azure MCP integration, and the listing assigns it three jobs: managing your Azure infrastructure, monitoring applications, and deploying resources. All three are described as happening directly from Claude Code. The listing's own wording is: "Manage your Azure infrastructure, monitor applications, and deploy resources directly from Claude Code." Someone working in Claude Code with the plugin installed could therefore, according to that description, deploy an Azure resource and also monitor an application from the same tool.